# Code review: four new entries in a Claude Code `marketplace.json`

The pull request sets `"pluginRoot": "./plugins"` under `metadata` and adds these plugin entries:

```json
{ "name": "shared", "source": "./../shared-plugin" }
{ "name": "linter", "source": "./plugins\\linter" }
{ "name": "formatter", "source": "team-a/formatter" }
{ "name": "docs", "source": { "source": "url", "url": "your-org/docs" } }
```

**`shared`:** This fails validation, because a relative source may not contain `..`. Move the plugin into the marketplace or give it an object source.

**`linter`:** Claude Code on macOS and Linux refuses a path that has a backslash anywhere past the leading `./`. Write `./plugins/linter`. With your `pluginRoot`, the bare name `"linter"` reaches the same directory.

**`formatter`:** `metadata.pluginRoot` applies only to bare names, which are single directory names without a `/`. This value has one, so it needs the `./` prefix. A source starting with `./` ignores `pluginRoot`, so if the folder is under `plugins`, write `./plugins/team-a/formatter`. The `pluginRoot` value itself is fine, since it is a relative path inside the marketplace.

**`docs`:** A `url` plugin source doesn't take `owner/repo` shorthand. It needs a full git URL using `https://`, `http://`, `file://`, or `git@`. No `.git` suffix is required, so an Azure DevOps or AWS CodeCommit URL could be pasted as written. The shape to follow:

```json
{
  "name": "docs",
  "source": {
    "source": "url",
    "url": "https://gitlab.example.com/your-group/docs.git",
    "ref": "main"
  }
}
```

**Distribution:** The description says users will add this marketplace through a direct link to the file, which is a `url` marketplace source. In that case Claude Code fetches only `marketplace.json`, and none of the relative entries can resolve, even once corrected. Each would need an object source such as `github` or `git-subdir`.